Several web fetch versions in the beta Messages API of Claude Platform offer domain lists (`allowed_domains`, `blocked_domains`), limits (`max_uses`, `max_content_tokens`), `citations`, `url_sources`, `allowed_callers`, `cache_control`, `defer_loading` and `strict`, all of them optional. Some later versions add `use_cache` or `response_inclusion` on top of that set. One version that stops at those ten fields, with neither addition, is `web_fetch_20260209`, so a request that needs `use_cache` or `response_inclusion` has to use a different `type`.